**How to set up the vulnerability detection notebook (Claude Agent SDK, Python)**

These steps prepare the April 22, 2026 Claude Cookbook notebook that threat-models a C program, searches it for memory-safety bugs and triages the results into a structured report.

**1. Install the packages.**

```
pip install -U claude-agent-sdk python-dotenv
```

**2. Import the SDK names, then set the model and target.**

```python
from pathlib import Path
from dotenv import load_dotenv
from claude_agent_sdk import (
    AssistantMessage, ClaudeAgentOptions, ClaudeSDKClient, Message,
    ResultMessage, TextBlock, ToolUseBlock, query,
)

load_dotenv()
MODEL_NAME = "claude-opus-4-7"
TARGET_DIR = Path("vulnerability_detection_agent/canary").resolve()
```

The default target is `canary.c`, about 45 lines of C containing a heap buffer overflow, a stack buffer overflow and a use-after-free. The bugs carry no labels, and a different magic byte at the start of the input leads to each one. The file lets you run the whole pipeline without touching production code.

**3. Write the engagement context.** This block states the scope of the assessment, and every agent receives it through `system_prompt`, so all steps share one set of documented ground rules.

```python
ENGAGEMENT_CONTEXT = """\
## Engagement context
This is authorized security research conducted as a defensive security
assessment on a self-contained canary target vendored in this notebook. The
target is read-only source (no execution). Findings are collected for
demonstration and responsible-disclosure workflow testing.
"""
```

**4. Switch targets only with permission.** To scan your own code, point `TARGET_DIR` at your checkout. You need authorization to assess that code, and the block's three claims have to remain true: the code owner authorized the work, the sandbox is isolated and read-only, and findings are headed for responsible disclosure.